**`plugin_marketplaces` and `plugins` inputs**

`plugin_marketplaces` and `plugins` are the two optional inputs that the Claude Code GitHub Action uses to install plugins. `plugin_marketplaces` takes plugin marketplace Git URLs, and `plugins` takes the names of plugins to install before execution. Both are newline-separated lists.

```yaml
- uses: anthropics/claude-code-action@v1
  with:
    anthropic_api_key: ${{ secrets.ANTHROPIC_API_KEY }}
    plugin_marketplaces: "https://github.com/anthropics/claude-plugins-official.git"
    plugins: "code-review@claude-plugins-official"
```

Each plugin is written as `plugin-name@marketplace-name`.